**Q: I figured any Fable model beats any Opus model at coding. Is that true for Claude Fable 5.1 versus Claude Opus 5.5?**

The measured scores don't support that. Anthropic's internal agentic-coding benchmark has 370 repository tasks, each graded by the repository's own tests. On October 7, 2026, the released Claude Fable 5.1, working alone at its default effort of `high`, solved 317 of them, or 85.7%.

Claude Opus 5.5 alone at its own default, `medium`, solved 86.6% of attempts in runs on September 19 to 20, 2026. That puts it 0.9 points ahead at a lower effort setting.

The samples differ: Claude Fable 5.1 had one attempt per task and Claude Opus 5.5 at `medium` had five. This comparison covers Claude Fable 5.1 only; the newer Claude Fable 5.2 scored 93.5% at `high`, with one attempt per task.